A voice assistant that cannot reach the microphone may need the operating system's permission. Windows users grant it under Settings → Privacy → Microphone by turning on access for Python/Terminal. Mac users switch on Terminal (or their Python IDE) in System Preferences → Security & Privacy → Privacy → Microphone. The error that points to this cause is `OSError: [Errno -9999] Unanticipated host error`. Both fixes appear under "Microphone Permissions" in the ElevenLabs <> Claude cookbook in Anthropic's claude-cookbooks repository.